**Q: Current date and time functions, per warehouse?**

The sql-queries skill, part of the Data Analyst plugin in Anthropic's knowledge-work-plugins repository, lists these for four dialects:

```sql
-- PostgreSQL
CURRENT_DATE, CURRENT_TIMESTAMP, NOW()

-- Snowflake
CURRENT_DATE(), CURRENT_TIMESTAMP(), SYSDATE()

-- BigQuery
CURRENT_DATE(), CURRENT_TIMESTAMP()

-- Redshift
CURRENT_DATE, GETDATE(), SYSDATE
```

Parentheses vary in these listings. `CURRENT_DATE` appears bare for PostgreSQL and Redshift and with parentheses for Snowflake and BigQuery. Snowflake writes `SYSDATE()` where Redshift writes `SYSDATE`. Among the four, the skill shows `NOW()` only under PostgreSQL and `GETDATE()` only under Redshift.